Before a Claude agent's history can be summarized by hand, its mix of strings, text blocks, tool calls and tool results has to become one piece of plain text. One way labels each line by origin: `[role] text` for string content or a `text` block, `[role→tool] name(input)` for a `tool_use` block, and `[tool_result]` for a `tool_result` block. Tool output is cut to its first 200 characters, so the summarizer never sees the remainder, and non-string bodies pass through `json.dumps` first:

```python
body = body if isinstance(body, str) else json.dumps(body)
lines.append(f"[tool_result] {body[:200]}{'…' if len(body) > 200 else ''}")
```

That rendering belongs to `demo_compact`, the Python compaction sample that the Claude Cookbook published on March 20, 2026.